A linked cloud account stays with the Anthropic organization that it was linked from, as far as self-service goes: you can neither unlink it nor move it yourself. Those changes go through your account team or Anthropic support. For that reason, confirm the signed-in organization first. The Verification Portal prints its name at the bottom of the sidebar, and clicking the name lets you select a different organization.